"I attached two spreadsheets yesterday, so why does the report say six files?" a marketing coordinator asked her company's Claude Enterprise administrator.

The administrator's report drew on List User Activity (`GET /v1/organizations/analytics/users`, API key with the `read:analytics` scope), specifically `chat_cowork_unified_metrics.chat.distinct_files_uploaded_count`. The coordinator had Chat and Cowork unified turned on, which puts Cowork's features inside claude.ai chat. That field counts distinct files linked to the user during such activity, and uploads are only one kind. Images that Claude's tools return while it works count as well. Files Claude delivers to the user in Chat are often included too, which sets the field apart from `chat_metrics.distinct_files_uploaded_count`. A long passage pasted into Chat usually registers as one file. The figure is approximate (typical error under 2%) in date-range mode, and it is null on aggregated rows where a distinct count cannot be computed.